**Briefing: centralized management for Claude leaves beta**

Anthropic's Claude changelog announced that centralized management is out of beta and generally available. The release, which is aimed at IT staff and admins, also supports more than one identity provider per company.

**What it is.** Centralized management gives a company one organization that governs several others. After the company enrolls, this parent organization sits above its Claude Enterprise organizations and its eligible Claude Platform organizations. Four areas are managed from the parent: domains, single sign-on, directory sync (SCIM), and related security settings.

**Where it is offered.** General availability covers Enterprise plans on the web. An admin begins by going to admin.claude.com and starting setup there.

**What cannot be reversed.** Enrollment can't be undone. A company that enrolls should expect the parent organization to go on managing those settings.

**Identity providers.** Using more than one identity provider within a single company is also generally available. The changelog names two kinds of parent organization that this applies to: those with a Claude Enterprise organization, and those with only Claude Console organizations. A company whose parent holds a Claude Enterprise organization qualifies under the first description, and a company whose parent holds nothing but Claude Console organizations qualifies under the second.